**Q: Flaky parser. Same kind of prompt to `claude-opus-5-6`, but `content` sometimes has two blocks and sometimes one. Is the API misbehaving?**

Both shapes are normal for the Claude Messages API. `claude-opus-5-6` has thinking on by default, so a response can contain a `thinking` block, which includes a `signature`, followed by a `text` block. On a simple question, Claude might skip thinking and send back only the `text` block. The answer's position therefore moves, and any parser that reads a fixed index will break some of the time. Match on the block's `type` instead, as this Python does with the returned `message`:

```python
text = next(
    (block.text for block in message.content if block.type == "text"), None
)
```